Priya, a management PhD student, files her reading by keyword. Everything on remote work sits in one folder, which hides the fact that some of those papers say it helps teams while others say it harms them.

Claude can draw her a literature map that clusters by argument. Such a map is a picture of the debate rather than a keyword tree, so two papers on the same subject can land in opposite camps, with a tension line showing where those camps disagree. Seeing that split is the purpose of the map.

To get it, she attaches the papers or a consolidated notes file to a conversation and asks Claude who agrees with whom and where the disagreements lie. A bare "organize these papers" tends to return a topic tree instead. The clusters remain Claude's interpretation, so she checks them against her own reading.